**Why does my cloud session ignore the setup on my laptop?**

Priya tunes Claude Code on her laptop until it behaves the way she likes. Then she starts the same task as a cloud session and finds that several of her settings have no effect.

The cause is where the work runs. In the terminal, the VS Code and JetBrains extensions, and the desktop app, Claude Code runs on Priya's own computer, and all of these read the same settings files. A Claude Code cloud session runs on a different machine, inside a cloud environment, and works on a fresh clone of her repository. It therefore reads only some of the settings files that a local session reads.

Priya should check where each setting is stored. Her copy of `~/.claude/settings.json` stays on the laptop, while a committed `.claude/settings.json` is read if the session started with one repository and none was added since.